**Import path for `MessageStream`? Can't find it.**

In the Claude TypeScript SDK it comes from `@anthropic-ai/sdk/lib/MessageStream`. You use this class in the browser to rebuild an SDK stream object from a Claude stream that your server relayed with `new Response(stream.toReadableStream())`.

```typescript
import { MessageStream } from "@anthropic-ai/sdk/lib/MessageStream";

// res is the response from the relaying server
const stream = MessageStream.fromReadableStream(res.body!);
stream.on("text", (delta) => console.log(delta));
const message = await stream.finalMessage();
```

What `fromReadableStream()` returns supports `.on("text")`, which hands you each new piece of text as a string, and `finalMessage()`, which gives the complete message. No API key is involved on the browser side. The relayed stream contains all events, thinking and tool calls among them, so send only the text from the server if users shouldn't see the rest.